Copilot Studio, Microsoft's tool for creating and customizing enterprise-grade agents, includes multiagent systems and prompt tools. According to Anthropic's September 24, 2025 announcement, these features let agent builders choose Claude for specialized tasks as they see fit. The Claude models offered in Copilot Studio at that launch were Claude Sonnet 4 and Claude Opus 4.1.